# Decision guide: choices before running the Long-Horizon Coding Agent Demo

**Do you need maintained code?** If so, the Long-Horizon Coding Agent Demo (anthropics/riv2025-long-horizon-coding-agent-demo) does not provide it. The repository was made for the AWS re:Invent 2025 demo and has been archived. The code is offered as-is for reference, no updates, bug fixes or security patches will follow, and issues and pull requests go unreviewed.

**Do you meet the prerequisites?** You need an AWS account with Bedrock AgentCore access, a GitHub repository with Actions enabled, a local Docker installation, and a configured AWS CLI and CDK. You also need the `agentcore` CLI:

```bash
pip install bedrock-agentcore
```

**CLI subcommands or `make`?** Choose the `make` targets. According to the README, the `agentcore launch/push/build` subcommands are broken.

**Guided or manual setup?** The README recommends the guided route, which is running `claude` in the repository. Claude then checks prerequisites, helps write a BUILD_PLAN.md (the project specification), deploys infrastructure and triggers the agent through conversation.

**Canopy or another app?** Canopy is the default. For anything else, use `PROJECT_NAME`, which the agent relies on to find build plans and configure each project.

**Anthropic API key or Bedrock?** The agent reads `claude-code/{env}/anthropic-api-key` from AWS Secrets Manager at runtime, but that secret is not needed if you use Bedrock. `{env}` is the environment name and defaults to `reinvent`.

**One GitHub token or several?** The default personal access token, which acts as the fallback, is stored at `claude-code/{env}/github-token`. An org-specific token at `claude-code/{env}/github-token-{org}` is optional.